An agency builds a contract-drafting tool and gives its largest client, a shipping firm, a dedicated Claude Platform workspace. Twice a forgotten code path has sent that client's requests unlabeled, and the team now searches logs by hand for misses.

The platform can enforce the label. A user profile is the record that identifies one end customer's traffic to Anthropic, and it has an ID starting with `uprof_`. The team attaches the shipping firm's profile to the workspace by setting `user_profile_id` in the Create Workspace or Update Workspace call. From then on, each inference request through that workspace has to carry that profile's ID, which on the Claude API travels in the `anthropic-user-profile-id` header. The API rejects a request that has another ID or none. One consequence to plan for: deleting the profile later requires archiving the workspace, which is permanent.